**My understanding is that the product part of `/competitive-analysis` in the research-agent demo is purely technical, so features and tech stack but no pricing. True?**

No, it's broader than that. The `/competitive-analysis` slash command in the research-agent demo (Anthropic's anthropics/claude-agent-sdk-demos repository) has a Product/Service Analysis section with four points:

- Key features and capabilities
- Technology stack (if relevant)
- Pricing strategy and tiers
- User experience and reviews

Pricing is therefore explicitly included, along with user experience and reviews. The technology stack is the only point of the four that carries a condition: the prompt asks for it "if relevant". Product/Service Analysis is the second section in the command's five-part framework.